**Q: Can I see when an environment's scope goes from one account to the whole org?**

A: Yes. The Claude Compliance API reports this in an `environment_updated` activity, returned by `GET /v1/compliance/activities`, as a `visibility` entry in the `updates` array. The entry has `previous_scope` for the visibility scope before the change and `current_scope` for the scope after it. Each takes the value `"account"`, `"organization"` or `"unspecified"`. The change you describe would appear like this:

```json
{"type": "visibility", "previous_scope": "account", "current_scope": "organization"}
```

Both scope fields are optional and nullable, so code that reads them should handle an absent or null value as well as the three strings.